`inferenceIdpOidc` in Claude Code's `managed-settings.json` turns on company-account sign-in to an LLM gateway, and it is set together with the gateway's address. That address goes in `ANTHROPIC_BASE_URL` under `env` and must start with `https`. The key requires Claude Code v2.1.347 or later. This configuration supplies the identity provider's client ID and issuer URL:

```json
{
  "env": {
    "ANTHROPIC_BASE_URL": "https://llm-gateway.example.com"
  },
  "inferenceIdpOidc": {
    "clientId": "YOUR_CLIENT_ID",
    "issuer": "https://login.microsoftonline.com/YOUR_TENANT_ID/v2.0"
  }
}
```